Claude Opus 5.6, Claude Fable 5.2, and Claude Mythos 5.2 are the three models that suit the capability-first approach, which starts with a highly capable model and optimizes for efficiency later. All three have adaptive thinking always on. Before existing code is moved to one of them, the migration guides should be checked for that model's breaking changes. An organization with a zero data retention (ZDR) arrangement should also check the model's data retention requirements before using it. Claude Mythos 5.2 is available only to organizations verified through Anthropic's verification programs.